A firm's IT support lead, Hannah, is writing an internal help sheet. For each add-on that the lawyers use, she needs to list whom to contact when it breaks, and one of them carries another company's name.

In Anthropic's Claude for Legal repository, the folder tells her. Plugins under `external_plugins/` are built and maintained by their vendors. They install from the Claude for Legal marketplace like any other plugin, so the lawyers see the same install step, but the vendor owns the code, the connector and the support channel.

The example listed there is `cocounsel-legal`, built by Thomson Reuters. In Claude Code it installs with the usual command:

```bash
/plugin install cocounsel-legal@claude-for-legal
```

On her help sheet, Hannah lists the vendor's address for that plugin, cocounselsupport@tr.com, because support for it runs through Thomson Reuters.